**A colleague told me Enterprise Frontier Safeguards is a single toggle and already out of beta. True?**

Neither claim is right. Enterprise Frontier Safeguards (EFS) is still in beta, and you use it under your agreement with Anthropic, such as the Internal use only terms, the Commercial Terms of Service, and the Service Specific Terms.

On Claude Platform, setup happens in the Claude Console and has five parts:

1. Get access.
2. Add your cloud resources, meaning storage buckets and encryption keys.
3. Turn EFS on for a workspace.
4. Set a policy for new workspaces, if you want one. This part is optional.
5. Check the setup.

Turning it on for a workspace is therefore the third part, after access and cloud resources. Do your planning first, since some choices can't be reversed.